**Damage check after a tool returned hostile text**

Hidden commands in a tool's output may have been acted on before anyone noticed. Go through the tool calls Claude has made since that output arrived and reverse what you need to. The history needs repair too on Claude API models with preserved thinking. Later `thinking` and `redacted_thinking` blocks are deleted. The offending output is overwritten with a brief placeholder such as "Removed." while its container remains, since a `tool_use` block can't be left without its `tool_result` block.